# Decision guide: which Claude Tag topic fits your need?

A team using Claude Tag can match its question to a topic in Claude Academy's "Introduction to Claude Tag" course. Tagging Claude is the starting point, and the other topics cover where Claude works and how it works there.

**You have not used Claude Tag yet.** Begin with "Get started with Claude Tag", whose first lesson is "Tag Claude to see what you can do".

**You are unsure where a piece of work belongs.** The same part of the course treats three places separately: Claude in a DM (direct message), Claude in a public channel and Claude in a private channel. The lesson "Pick the right place for the work" addresses the choice itself.

**You want to adjust the work Claude produces.** Memory and instructions are the two means the course names for refining Claude's work. They are one way of shaping how Claude operates in your team's channels.

**You want answers from Claude when nobody has tagged it.** The feature to learn is proactivity, which lets Claude reply without being tagged.

**The same job keeps coming back.** Claude Tag allows recurring work to be put on a schedule, and the course has a lesson on doing so.

The last two needs are easy to confuse. Proactivity concerns Claude replying with no tag, while scheduling concerns work that repeats.